**Send as: API key options for Claude custom connectors**

Send as controls how Claude sends the key for a custom connector (a link to a remote MCP, or Model Context Protocol, server) whose sign-in method is "API key." Paste the key, then choose an option. "Authorization: Bearer" adds "Bearer" for you. "Authorization (no prefix)" is for another prefix, such as "Basic," which you include yourself. On Team and Enterprise plans, everyone who uses the connector reaches the service with that same key, so use one limited to what members should access.